**Why a bare `"Edit"` rule in a repository is flagged on a self-hosted runner**

*I put `"Edit"` in my repo's `permissions.allow`. It's the repo's own settings, so it only covers the repo's files, doesn't it?*

It covers far more. A bare `"Edit"`, `"Write"` or `"NotebookEdit"` entry matches the tool regardless of path, which grants writes anywhere on the host and not just in the workspace. In Claude Code self-hosted environments (public beta on Team and Enterprise plans), keep such entries out of a repository-committed `permissions.allow`.

The runner's write-scope confine guard flags a session that has one. When the runner uses `--confine-repo-settings enforce`, it refuses to spawn the session instead of logging and continuing. Replace the entry with a rule scoped to the workspace, such as `"Edit(/**)"`.